Syncing dotfiles between machines, a freelancer who builds a screenplay-feedback tool is about to push her whole `~/.config/anthropic` folder to a shared repository. One subfolder, `credentials`, contains a file she never created.

The Claude SDK wrote it. Each profile (a named configuration read by the SDK and the `ant` CLI) has a credentials file at `<config_dir>/credentials/<profile>.json`. It holds `version`, the cached `access_token`, `expires_at`, and, for interactive sign-in, a `refresh_token`. The file is secret, and the SDK writes it with mode `0600`.

She should leave that subfolder out of the repository, for example with this `.gitignore` line:

```text
credentials/
```

The neighboring `configs/<profile>.json` files are a different case. They carry `version`, the `authentication` block, `organization_id`, `workspace_id`, and `base_url`, are non-secret, and are safe to commit.